**I'm writing `availableModels` for our Claude Code rollout on Bedrock with enforcement on. I assumed the region prefix doesn't matter in the entries. Right?**

It does matter. When `enforceAvailableModels` is set in managed settings, Claude Code's startup model checks compare each `availableModels` entry with the inference profile ID they would send to Amazon Bedrock, and that ID includes its region prefix, such as `us.`. Write your list in those IDs.

For a deployment whose models resolve to `us.` profiles, this permits Opus 4.8 and Sonnet 4.5:

```json
{
  "availableModels": ["us.anthropic.claude-opus-4-8", "us.anthropic.claude-sonnet-4-5-20250929-v1:0"],
  "enforceAvailableModels": true
}
```

Limiting the startup checks this way applies on the Amazon Bedrock Invoke API and requires Claude Code v2.1.287 or later.